Someone who would rather not keep a separate login for another app can sometimes reuse their Claude account instead, both to create the account with that app and to get back into it later. Having no Claude account yet isn't an obstacle, because the login prompt lets a newcomer make one. This works only in apps that have chosen to offer it, through buttons labeled "Sign in with Claude" or "Continue with Claude." The feature, signing in to other apps with Claude, is in beta, and Enterprise plans can't sign up for an app during the step of connecting it to Claude.